A ticket in the backlog of a car-rental chat agent reads: "Store a last-reply timestamp per customer, compare it with the clock, and decide whether Claude still remembers the conversation." The team estimates two days.

They can close it. The agent uses message threads, the Messages API beta (header `message-threads-2026-08-12`) in which the server keeps a conversation briefly, and threads need no timer. A clock would guess poorly anyway: 5 minutes after the last stored response is the planning figure, yet a thread might end earlier or last longer, at most 1 hour.

The agent simply sends the continue request, with `"thread": {"type": "continue", "previous_message_id": "<previous id>"}`. If a 404 with code `thread_not_found` comes back, it replays by sending the full conversation, new messages included, with `system` and `tools` in a create request. It then continues from the new response `id`.